**Q: Does the Getty Images MCP server for Claude split search into separate tools for creative versus editorial content? I think I remember it doing that.**

It does. The Getty Images MCP server, listed in the Claude marketplace, has four search tools, one for each pairing of content type (creative or editorial) with medium (images or videos):

- `search_for_creative_images_by_phrase`
- `search_for_creative_videos_by_phrase`
- `search_for_editorial_images_by_phrase`
- `search_for_editorial_videos_by_phrase`

All four names follow the same pattern and end in `_by_phrase`. The listing associates its editorial and creative search with imagery that matches real-world moments or brand-driven creative work. The server requires an existing Premium Access subscription or Editorial Subscription permission from Getty Images.